Suppose the document library holds 4471-B at Rev C, dated 2026-06-11, while the NetSuite item master records Rev B and open demand on PO-8841 was placed against Rev B. Claude's task is to report each revision along with where it came from and its date, then ask document control to confirm the right one before a supplier receives anything. Picking a winner is left to the owner of the controlled document. The scenario is the sample report in Claude for Manufacturing's `supplier-quote-request` skill.